**If we step up from Claude Haiku 5.5 for harder tasks, what do the other models cost, and do we get a bigger window for the money?**

The limits stay the same. Claude Sonnet 5.6, Claude Opus 5.6, and Claude Fable 5.2 each have a 1M token context window and 128K max output on the synchronous Messages API, matching Claude Haiku 5.5.

Price and comparative latency do change. Base prices are per million tokens, input then output:

- **Claude Sonnet 5.6:** $2 / $10, rated Fast
- **Claude Opus 5.6:** $4 / $20, rated Moderate
- **Claude Fable 5.2:** $8 / $40, rated Moderate

Latency ratings are relative to the current lineup, and actual latency depends on prompt length, output length, and thinking effort.